Once the tinyexpr C → Rust port finished on 2026-06-11, its cost was unreconstructable, as the run notes of Anthropic's Claude Code Migration Kit put it for Run 2. The kit responded by logging as the work proceeds, with each gate appending to one file:

```
migration/cost-log.tsv
```

A second adjustment followed Run 3, where agents wrote malformed rows into that log. Since then the prompts have included a literal example row.